**Pairing session: where does the `try` go when Claude's tool JSON cannot be parsed?**

Two developers are hardening a service whose streamed Claude API requests set `eager_input_streaming: true` on user-defined tools, so tool input arrives unbuffered.

**Junior:** I wrapped only the final read in Python. Is that enough?

**Senior:** No. For JSON it cannot parse at all, the Python SDK raises `ValueError` from the stream iterator, so the guard goes around the entire `with client.messages.stream(...)` block.

**Junior:** And our TypeScript worker?

**Senior:** That SDK materializes the input at the `content_block_stop` event, and the error rejects whatever you are awaiting then. If you iterate events, that is the `for await (const event of stream)` loop; otherwise it is `await stream.finalMessage()`. Put iteration and final read inside one `try`. With the Tool Runner (beta), in either language, the same error comes out of the runner's iteration, so wrap that loop.

**Junior:** Then I catch everything and retry?

**Senior:** Catch only the parse error, and cap the retries. Typed API errors such as `RateLimitError` and `AuthenticationError` get rethrown, or an auth or rate-limit failure would be mistaken for bad JSON.

**Junior:** Can I report the problem to Claude instead of retrying?

**Senior:** Only when you hold the `tool_use` block, as in raw SSE or a manual loop after `finalMessage()` or `get_final_message()`. Then skip the tool and return a `tool_result` with `"is_error": true` and content `{"INVALID_JSON": "<the unparseable input you received>"}`, serialized by a JSON library so that quotes are escaped. When the Python stream or either runner raised before the block completed, no `tool_use_id` exists, and you re-issue the request.